An engineer building a bridge-load calculation assistant reads that `thinking.block_binding` is among the settings allowed to differ when a turn continues. She flips it on a continuation after a long run hit the server timeout, and the Claude API answers with `resumption_request_changed`.

Both observations are consistent with Resumable Messages (beta, header `resumption-2026-10-08`), where a resumption token continues a stopped turn. A resuming request is allowed to change `thinking.block_binding`. However, a new value can alter which blocks Claude sees. The error appears when two conditions meet: the change does alter those blocks, and the token came from a stop at `max_tokens` or at the server timeout.

Her token came from a timeout stop, so the safe course is to resend the request with the original `thinking.block_binding` value and save the new setting for a fresh turn.